**Q: Claude Tag, missing `users:read` error in a Slack channel. Fix? And how do I test it?**

Have a Slack workspace admin re-approve the Claude app from Claude for Slack (https://claude.com/claude-for-slack). Don't uninstall it first, because the re-approval installs over the existing app. Claude needs `users:read` to check a channel for guests before replying, which it does when **How should Claude work in channels with guests** is set to **Restrict** or **Channel only** for the channel's scope. The error means your install predates that permission. To test, mention `@Claude` in the affected channel. If the fix worked, the mention gets a reply instead of the permission message.